A market-research agent tells the API on every call how much of its allowance for the job is left. It ran fine until the developer added a step that summarizes the history. That step now fails with a 400 error.

The field responsible is `output_config.task_budget.remaining`, the `remaining` value of a task budget. On-demand compaction (Claude API beta, header `compact-2026-09-04`) rejects it in two places: on the request that sets the `compaction` parameter, and on any later request whose `messages` carry the resulting compaction block. Removing it from the summary request alone is therefore not enough.

The agent should leave `remaining` unset on the compaction request and on all turns that include the block. The SDK tool runner passes a task budget to its compaction request unchanged, so `remaining` must be unset there as well.